**Turning off up-front thinking: confirm the model accepts it**

Sending `thinking: {type: "between_tools"}` turns off up-front thinking, but whether a model accepts that setting is reported model by model. Since October 15, 2026, code can read the answer from the Claude API before building the request. Fetch one model with `GET /v1/models/{model_id}`, or list them with `GET /v1/models`, and inspect the Models API field added that day, `capabilities.thinking.types.between_tools`.